**Q: I've got a big piece of work that splits into many parts, and juggling a dozen browser tabs of Claude Code cloud sessions is wearing me out. Can Claude manage them for me?**

Use a project. In Claude Code, a project is a single conversation in which Claude coordinates parallel cloud sessions on your repositories and reports back to you. Claude starts the sessions and keeps track of them, so it suits the case where one body of work needs many cloud sessions. Bear usage in mind: cloud sessions share rate limits with the rest of your account's Claude and Claude Code activity, and tasks running in parallel consume those limits proportionately.